**Line numbers for citations in a .txt file?**

*I paste log-style notes into the Claude API as a plain text document with citations enabled. I assumed citations would come back as line numbers. Am I wrong?*

Yes. A citation to a plain text document gives a character index range. The count is 0-indexed, so the first character of the document is position 0, and the end index is exclusive: a range from 0 to 19 covers characters 0 through 18.

Before Claude answers, the API chunks the plain text content into sentences, which become the smallest pieces that can be cited. The character range then locates the cited sentence or run of consecutive sentences. Other document types differ: PDFs use 1-indexed page ranges, and custom content documents use 0-indexed block ranges.